Delaying a first scan does not postpone the promotional credits for Claude Security (beta), because the two-month clock runs regardless of use. For an organization already on Claude Enterprise, it starts October 21, 2026, with months ending at 00:00 UTC on November 21 and December 21. For one that joins Claude Enterprise after October 21, it starts on the day of sign-up, subject to the December 31, 2026 cutoff. This schedule belongs to the Claude Security launch offer.